Suppose that workspace `wrkspc_01AbCdEf23GhIj` on Claude Platform on AWS should keep serving synchronous inference but refuse new batches and uploaded files. The IAM JSON for that behavior uses `"Effect": "Deny"`, two creation actions, and the workspace ARN as the resource:

```json
{
  "Version": "2012-10-17",
  "Statement": [
    {
      "Effect": "Deny",
      "Action": [
        "aws-external-anthropic:CreateBatchInference",
        "aws-external-anthropic:CreateFile"
      ],
      "Resource": "arn:aws:aws-external-anthropic:us-west-2:123456789012:workspace/wrkspc_01AbCdEf23GhIj"
    }
  ]
}
```

Replace the region, account ID and workspace ID with your own values, and pair the policy with one that allows inference. This document is the feature lockdown for a workspace that handles Zero Data Retention (ZDR) data.